A curriculum lead at an all-through school is mapping how ideas build from the early primary years into secondary, and where history and geography might reinforce each other. A pile of unrelated worksheets would not help him.

He can look to the Oak National Academy connector, which lets Claude access Oak's library of lessons and resources aligned to England's national curriculum. According to the connector's listing in the Claude marketplace, the library covers every national curriculum subject across Key Stages 1 to 4. The listing also says it is all planned for progression across these phases, with cross-curricular links between subjects.

Progression speaks to his first aim and the cross-curricular links to his second. Two limits remain: Claude will not always draw on Oak's content, and a small amount of it is unavailable through the connector.